**Q: I'm nervous about the org-wide toggle in Claude Enterprise. Our custom roles are all set up, but doesn't enabling a feature there hand it to everybody?**

Not once custom role permissions are in place and members have been migrated to the "Custom" role. At that point, the organization-level toggle makes the feature available for role-based assignment rather than on for everyone, and custom role permissions control who can use it.

For settings managed by role-based access control, both the organization setting and the role setting must be on for a member to get access. If you enable Cowork under Organization settings > Cowork, a "Custom" member whose roles don't grant it still can't use it. This applies to members set to "Custom"; those with the User, Admin, or Owner role get permissions directly from those roles.